To nudge a customer about an overdue bill, one template email opens its subject with "Quick reminder:" followed by the invoice number and the amount owed. The message names the invoice, the sum and the due date, remarks "I haven't seen payment come through yet", and offers an online payment link. It closes with "Thanks so much, and let me know if anything looks off on the invoice." This is the sample gentle reminder in invoice-chase, a skill in Anthropic's Small Business plugin.